To choose which GitHub repos are cloned automatically when a new @Claude session starts, an admin fills in a list on an agent scope. Care is needed at lower levels: if a channel agent scope lists even one repo, the list it would have inherited from its parent is dropped completely, and only leaving the setting empty keeps the inherited list. This first-non-empty rule governs the setting named default source repos, which is documented in the `config-guide` skill of the claude-tag-troubleshoot plugin.